Two engineers on a travel-booking MCP server disagree about how to pack a half-finished call's progress before passing it through the client. Lena wants readable JSON for debugging, Oskar wants compact binary, and both assume clients expect one particular layout.

Clients expect none. In Model Context Protocol proposal SEP-2322 (Multi Round-Trip Requests, created 2026-02-03), that progress travels in `requestState`, an opaque string meaningful only to the server. The server may encode it in any format, such as plain JSON, base64-encoded JSON, an encrypted JWT or serialized binary. A value in a result might look like this:

```json
"requestState": "eyJyZXNvbHV0aW9uIjoiRHVwbGljYXRlIn0..."
```

Either engineer's choice is therefore allowed. The format does not change one obligation: when a client sends `requestState` back on a retry, the server MUST always validate it, because the client is an untrusted intermediary.